**I've debugged plenty of web apps, but never one inside Zoom. Where do Zoom Apps usually break?**

According to the zoom-apps-sdk skill in the Zoom plugin (anthropics/knowledge-work-plugins), 90% of Zoom Apps issues come from three causes. The first is the domain allowlist in the Zoom Marketplace: an unlisted domain produces a blank panel with no error. A global variable conflict is the second, because the CDN script already defines `window.zoomSdk` and redeclaring that name causes a SyntaxError. The third is missing capabilities, since `config()` must list every capability and unlisted ones throw errors. The 90% figure is the skill's own claim. Its diagnostic table is in `troubleshooting/common-issues.md`.